**One board pack, four apps**

Ahead of a board meeting, a nonprofit's finance director is juggling a narrative report in Word, a budget workbook, a slide deck, and an email thread with the treasurer. He expects to explain the situation to Claude afresh in each program and carry details across by hand.

Claude for Word shares context with Claude for Excel, PowerPoint, and Outlook. As a result, a single conversation can span his open document, workbook, deck, and inbox. While drafting the report in Word, he can keep working within the same conversation that covers the budget, the slides, and the email.

Claude for Word is an add-in generally available on Pro, Max, Team, and Enterprise plans. Shared context is distinct from the Instructions field in Settings: Instructions set in Word remain separate from those set in Excel or PowerPoint.